**Q: My handler switches on `input.action`, and with `computer_toolset_20260801` that field is missing. How do I know what Claude wants to run?**

Client toolsets on the Claude Messages API have no `action` field. Each operation is a member tool of the set, and the `tool_use` block identifies it this way:

- `name` is the member name, such as `screenshot`.
- `toolset_name` is `computer` or `browser`.
- `input` holds only that member's parameters.

Dispatch on the `toolset_name` and `name` pair, not on `name` alone. One of your custom tools might share a member's name, and `computer_toolset_20260801` and `browser_toolset_20260801` share names with each other. A `screenshot` call with `toolset_name` `browser` and one with `computer` need different handlers.